Cache pre-warming on Claude Platform does not work with extended thinking, the deprecated mode that sets a thinking budget through `budget_tokens`. The conflict comes from `max_tokens`: a request that sets `max_tokens` to 0 cannot carry a budget. This is consistent with the general budget rule, which requires `budget_tokens` to be at least 1,024 and lower than `max_tokens`.